**Body parameters of Update Workspace**

The Update Workspace endpoint of the Claude API's beta organization API (`POST /v1/organizations/workspaces/{workspace_id}`) defines seven body parameters, and none of them is required:

- `data_residency`
- `display_color`
- `external_key_id`
- `inference_data_privacy`
- `name`
- `tags`
- `user_profile_id`

Because every one is optional, a valid body can hold a single parameter, as in this rename:

```json
{ "name": "Research" }
```